After walking a kitchen remodel, a contractor talks through the job into her phone for two minutes on the way back to the office. Turning that recording into something a client can sign is the part she dreads. Claude for Small Business has a workflow for it, `/proposal-builder`, which she can also start by asking "turn this into a proposal."

The first step is to give Claude the raw material. She attaches the voice memo, photos, or an RFP (request for proposal), or she pulls a call transcript. Claude then produces a branded proposal priced from her past jobs, so the numbers come from work she has already done. The proposal waits for her edits, and it goes out for signature once she approves it.